**What does a conditional memory update look like?**

*I want to update a Managed Agents memory only if it hasn't changed since I fetched it. Python example? And do I compute the hash myself?*

There's no need to compute it, since the memory object you read earlier carries `content_sha256`. Send that value back in a `precondition` dictionary whose `type` is `"content_sha256"`. For a Claude Managed Agents memory store (public beta), using the Python SDK:

```python
mem = client.beta.memory_stores.memories.retrieve(memory_id, memory_store_id=store.id)

client.beta.memory_stores.memories.update(
    mem.id,
    memory_store_id=store.id,
    content="CORRECTED: Always use 2-space indentation.",
    precondition={"type": "content_sha256", "content_sha256": mem.content_sha256},
)
```

The hash describes the previously read content, not the replacement text. Should the stored content differ by then, the update is rejected with a `409`.